A researcher on a slow network sends Claude Code a request and gets nothing back at first: the API has sent no response headers. On an older version, the retry gave up after another 3 minutes, and he was left unsure what to adjust.

Claude Code 2.1.261, released September 4, 2026, improved the handling of this case. When the API sends no response headers, the retry began waiting up to `API_TIMEOUT_MS` instead of another 3 minutes. `API_TIMEOUT_MS` is 10 minutes by default. The release also rewrote the messages so that they say what to change. On 2.1.261 or later, he can let the retry run, read the message for the adjustment it names, and know that `API_TIMEOUT_MS` governs the length of the wait.